Before trusting a text version of an earnings deck, a fintech developer named Joaquín wants proof that the numbers survived the conversion. He has a narration that Claude wrote from the slides, stored in a Python variable `narration`.

The Claude Cookbook recipe on charts, graphs and slide decks runs a sanity check for this: ask questions of the narration alone, with no PDF attached. The text-only prompt assigns the role of an expert financial analyst, puts the narration in `<transcript>` tags and puts the question in `<question>` tags. With the Anthropic Python SDK, where `client` is an `Anthropic()` instance, the Claude API call to `claude-sonnet-5-5` looks like this:

```python
question = "What percentage of q4 total revenue was the Segment business line?"
prompt = f"""You are an expert financial analyst analyzing a transcript of Twilio's earnings call.
Here is the transcript:
<transcript>
{narration}
</transcript>
Please answer the following question:
<question>
{question}
</question>"""
messages = [{"role": "user", "content": [{"type": "text", "text": prompt}]}]
response = client.messages.create(model="claude-sonnet-5-5", max_tokens=8192, messages=messages)
```

In the recipe's Twilio Q4 2023 example, the answer was approximately 7%.